**The fallback model in self-hosted Claude Managed Agents**

The fallback model is the Claude model that answers a request after a safety classifier declines it, on the `anthropic` provider. Anthropic picks it, and it might be less capable than the agent's own model. No event announces the swap. If it wrote the latest reply, retrieving the session shows its ID in place of the agent's. To prevent this, set `inference.model_fallback` to `false` and apply the change. Only models named by agents are then allowed, and declined requests end the turn with a refusal. Only `anthropic` accepts that setting.